On Claude Platform on AWS, a retired model does not pause a Claude Managed Agents (beta) scheduled deployment. Its cron schedule keeps firing, and every trigger adds another failed record to the run history. Two changes end the pattern: make the model changes on the agent, then update the deployment with that agent's ID in `agent` so it runs the newest version. Until both are done, the failed runs carry the type `session_creation_rejected_error`.